**Reusing one MCP tunnel for another deployment**

An engineer who wants another install of a Claude Enterprise MCP tunnel that is already in place should not ask for a second tunnel. The Owner skips **Create tunnel**, goes to the current tunnel's page in claude.ai, and issues a new connect token whose name refers to the added install. Delivery follows the usual split: the ID and domain are given to the engineer, and tokens, both connect and setup, go by way of the organization's secrets manager.